**One Terraform repo creates workspaces and also agents. Admin API key or Developer API key?**

Neither covers both. On the Claude API, the Anthropic Terraform provider's resource groups accept different keys.

A workspace-scoped Developer API key works for Claude Managed Agents resources (agents, environments, vaults, skills, memory, deployments) and for none of the organization resources.

An Admin API key is refused for Managed Agents resources. It is accepted for workspaces, workspace members, external keys, OpenTelemetry destinations and organization user data sources. Even there, use a token with the `org:admin` OAuth scope to change workspace members, external keys or OpenTelemetry destinations. Service accounts, workspace service accounts and federation resources don't take the Admin API key at all.

For your repo, the Admin API key can create the workspaces and the Developer API key can create the agents.